Each afternoon, bootcamp graduate Leila pastes the same paragraph into Claude Code to ask for a careful review of her changes. She wants to save that role once, but she doesn't know what the file should look like.

She needs a custom subagent definition. It is Markdown with YAML frontmatter between `---` lines, followed by a body of instructions:

```markdown
---
name: code-reviewer
description: Expert code review specialist. Use immediately after writing or modifying code.
tools: Read, Grep, Glob, Bash
model: inherit
---

You are a senior code reviewer ensuring high standards of code quality and security.
```

The frontmatter holds `name`, `description`, and a comma-separated `tools` list. Some example subagents add `model`, while the example debugger omits it. Claude reads the description to decide when to delegate, so the examples include timing cues such as "Use immediately after writing or modifying code" or "Use proactively when encountering any issues."